**Gateway refuses tool search requests from Claude Code**

A gateway refusal with any error besides 400 or 422 can follow an update to Claude Code 2.1.359, released on January 5, 2027. That version changed sessions at an Enterprise admin console gateway so that they send tool search requests. If the gateway turns those requests away with such an error, the remedy is in the console: switch off the option labeled "Enable tool search".